**Left a placeholder in `anthropic-beta`. Will the Claude API answer with a 404?**
*My request template still says `anthropic-beta: BETA_FEATURE_NAME`. No such feature exists, so I expect "not found."*

Expect HTTP `400` rather than a 404. The `anthropic-beta` header switches on experimental Claude API features, and the API checks the names sent in it. A name that matches no beta, such as your placeholder, gets the request rejected with status `400` and an error of type `invalid_request_error`. Naming a real beta that your organization has no access to produces that same status and error type. Replace the placeholder with the exact name from the feature's documentation. For context editing, that is:

```http
anthropic-beta: context-management-2025-06-27
```